`onRecordingStatus(RecordingStatus status)` is the callback on the Zoom Meeting SDK's `IMeetingRecordingCtrlEvent` that reports local recording status changes. Its values include `Recording_Start`, `Recording_Stop`, `Recording_Pause`, `Recording_Connecting` and `Recording_DiskFull`, the last meaning that recording stopped because the disk is full. Cloud recording status goes to a different callback, `onCloudRecordingStatus(RecordingStatus status)`. The partner-built Zoom plugin's Windows example switches on the value and handles the disk case like this:

```cpp
case Recording_DiskFull:
    std::cerr << "Recording stopped - disk full!" << std::endl;
    break;
```